The use-case-triage skill in Anthropic's ai-governance-legal plugin (claude-for-legal repository) applies the registry, red lines and governance tiers configured for the regulatory footprint in the team's practice profile. It notes that AI rules vary materially by jurisdiction, so an APPROVED classification in one footprint may be CONDITIONAL or prohibited in another. If a deployment touches a jurisdiction that is not in the configured footprint, Claude is told to surface that and re-triage rather than extend by analogy.